**Two lock messages in the migration log**

`a migration still waits for {lock}` and `the database ended a migration's wait for {lock}` point to the same cause when either repeats in the self-hosted Claude Managed Agents migration log: another transaction is blocking the migration. Let that transaction finish if you can. Ending it discards its uncommitted work, and is done with this statement, using the blocker's `pid`:

```sql
SELECT pg_terminate_backend(<pid>);
```

After the migration's Job finishes or fails, run `helm upgrade` again.